A theatre's box-office system has a saved agent for reconciling ticket sales and a cloud environment for it to work in. What the developer still lacks is the TypeScript call that brings the two together when the manager presses "Run".

In Claude Managed Agents that call creates a session, through the beta namespace of the Anthropic SDK:

```typescript
// agent and environment already exist
const session = await client.beta.sessions.create({
  agent: { type: "agent", id: agent.id, version: agent.version },
  environment_id: environment.id,
  async_tools: { type: "enabled" },
});
console.log(session.id, session.status);
```

The `agent` field points to the existing agent by ID and version, `environment_id` names the environment, and `async_tools` is set to `{ type: "enabled" }`. The object that comes back exposes `session.id` and `session.status`, which she logs for each run. Only this call goes behind the button; creating the agent stays in setup and out of the request path.